On her first day, Ingrid tried to start Claude Code with her company's Anthropic Console account. The flow she remembered involved creating an API key, but her organization doesn't allow API keys, so she assumed she was stuck.

Claude Code 2.1.243 (August 25, 2026) added a keyless way in. Ingrid runs `/login`, chooses Anthropic Console and then picks "Sign in with your Console account", which is the recommended option. It was added alongside the option to create an API key, which remained available, so that organizations that don't allow API keys can sign in. If the keyless choice doesn't appear under `/login` → Anthropic Console, she can run `claude --version` to see whether her installation is older than 2.1.243.